On call for a recruiting platform, Yusuf sees the company's Linux meeting bot fail on a Zoom call. The log shows only a result constant, and he has to work out what it means.

Many calls in the Zoom Meeting SDK for Linux return an `SDKError`. The Linux reference in the partner-built Zoom plugin (anthropics/knowledge-work-plugins) lists these codes:

| Code | Meaning |
|---|---|
| `SDKERR_SUCCESS` | Success |
| `SDKERR_INVALID_PARAMETER` | Invalid parameter |
| `SDKERR_UNINITIALIZE` | SDK not initialized |
| `SDKERR_UNAUTHENTICATION` | Not authenticated |
| `SDKERR_NO_PERMISSION` | No permission |
| `SDKERR_NO_AUDIODEVICE_ISFOUND` | No audio device |
| `SDKERR_NO_VIDEODEVICE_ISFOUND` | No video device |
| `SDKERR_INTERNAL_ERROR` | Internal error |
| `SDKERR_SERVICE_FAILED` | Service failed |
| `SDKERR_MEMORY_FAILED` | Memory allocation failed |
| `SDKERR_TOO_FREQUENT_CALL` | API called too frequently |

Yusuf's log reads `SDKERR_TOO_FREQUENT_CALL`, so the bot called an API too frequently. The reference's recording example compares the result with the success code before continuing:

```cpp
SDKError canStart = recordCtrl->CanStartRawRecording();
if (canStart == SDKERR_SUCCESS) {
    recordCtrl->StartRawRecording();
}
```